**Every so often my chat window keeps showing a reply as "still typing" even though the agent's turn is over. I build the display from Claude Agent SDK stream events. What's going on?**

Check your SDK version. Before Claude Code v2.1.290, a stream that was cut off mid-message could end the turn without sending `message_stop`, the event that marks the end of a message. A reply rendered from stream events could then stay shown as in progress. Streams get cut by things like an interrupted turn, a dropped connection, or a fallback to a non-streaming request.

The fix is to update the SDK. The TypeScript Agent SDK bundles Claude Code v2.1.290 or later from v0.3.290, and the Python Agent SDK does so from v0.2.164.